**Do Managed Agents webhooks tell me anything about environments?**

*A teammate insists that environments aren't covered by webhooks, so our dashboard has a timer that re-fetches every environment to see what changed. Is he right?*

His information is out of date. On July 22, 2026, webhooks for Claude Managed Agents were extended to cover the environment lifecycle and the memory store lifecycle. That release brought seven event types in two families: four named `environment.*` and three named `memory_store.*`. The purpose of the change was to let an application react to lifecycle changes in environments and memory stores without polling. Your dashboard can respond to the `environment.*` events as they arrive, and the `memory_store.*` events do the same job if you also track memory stores.